High-stakes changes to production infrastructure still call for the user's own review of Claude's actions, according to Anthropic's recommendation of August 7, 2026. The reason is that the automated check on tool calls in Claude Code depends on classification systems, so some risk remains. Anthropic attached this warning to auto mode, the permission mode that replaces approval prompts with a classifier, while saying it believes the mode lowers risk for most users.